**Keeping log output away from stdout in a Java MCP server**

To record diagnostics without damaging a STDIO-based Model Context Protocol (MCP) server in Java, log output has to stay off stdout, because text written there corrupts JSON-RPC messages. Two destinations are suitable: stderr and log files. Picking a logging library is only half of the job, as its configuration also needs a check to make sure nothing is routed to stdout. Together these steps, a library that targets stderr or files plus a verified configuration, make up the logging best practice for Java MCP servers.